**Q: Our developers should be able to pick Opus and Sonnet models in Claude Code, except Opus 5.5. What does the config look like?**

Combine an allowlist with a block list in `managed-settings.json`:

```json
{
  "availableModels": ["opus", "sonnet"],
  "deniedModels": ["claude-opus-5-5"]
}
```

`availableModels` uses the family aliases to permit Opus and Sonnet models. `deniedModels` then removes Opus 5.5, because it blocks a model even when the allowlist permits it. Developers won't see Opus 5.5 in the `/model` picker, and Claude Code rejects it as a selection. `deniedModels` works only in managed settings and requires Claude Code v2.1.283 or later.